**Moving a batch job to Foundry, Vertex AI or Bedrock**

A batch workload written for the Claude API cannot move unchanged to Microsoft Foundry, Vertex AI or Amazon Bedrock, because none of them supports Message Batches. Those three platforms also lack the Models API, the `inference_geo` data residency parameter and the advisor tool. All four work on the Claude API and Claude Platform on AWS, where the advisor tool is a beta and the other three are generally available.